**Scope and exceptions of the `allowed-tools` condition**

`allowed-tools` frontmatter pre-approves tools, and the Claude Enterprise Plugins API treats it as a condition for `reach: privileged` on a plugin version that is not `remote`. The check covers every Markdown file in the version, whether it is a skill, a command, or something else. Two kinds of value are exempt: an empty one, and one that lists only tools from `AskUserQuestion`, `TodoWrite`, and `ToolSearch`. Adding any other tool to the list removes the exemption.